Woodstitch — Human TTS & Voice AI Evals, a plugin in the Claude marketplace on claude.com, adds two things. One is the set of Woodstitch MCP (Model Context Protocol) tools. The other is a skill that, as the listing puts it, "knows when and how to run a listening test." The listening tests in question are studies in which paid human listeners judge a user's text-to-speech audio blind.